**Q: First week with the Claude API, and the naming confuses me. Some model names end in a date, some don't, and people say "alias" and "snapshot" like I should know. Where is this explained?**

Read the Model IDs and versioning page, which explains how model IDs, aliases and pinned snapshots work:

https://platform.claude.com/docs/en/about-claude/models/model-ids-and-versions

Claude Haiku 4.5 shows the terms in use. On the Claude API, `claude-haiku-4-5-20251001` is the pinned snapshot, and `claude-haiku-4-5` is a convenience alias, a shorter name that resolves to that snapshot. IDs can also differ between platforms. The same model is `claude-haiku-4-5@20251001` on Claude Models on Google Cloud (Google managed) and `anthropic.claude-haiku-4-5` on Amazon Bedrock.